**Sorting Security posture activities into two review queues**

A team wants one queue for risk decisions that need a second reviewer and another for controls that need follow-up. Its security information and event management (SIEM) system stores Security posture activities from the Compliance API Activity Feed, and two of Anthropic's sample rules fill the queues. Both are written in no particular query language.

The second-reviewer queue takes cases in which someone accepted the risk of not meeting a security control:

```
type == "org_security_control_attestation_updated"
AND status == "accepted_risk"
AND actor.type != "system_actor"
```

The follow-up queue takes controls that someone attested as Failed:

```
type == "org_security_control_attestation_updated"
AND status == "control_failed"
AND actor.type != "system_actor"
```

Only the `status` value separates the two. Four activities of this type would be sorted as follows.

| `status` | `actor.type` | Queue |
|---|---|---|
| `accepted_risk` | `user_actor` | Second reviewer |
| `control_failed` | `user_actor` | Follow-up |
| `accepted_risk` | `system_actor`, with `action` of `lapsed` | Neither |
| `control_failed` | `system_actor`, with `action` of `lapsed` | Neither |

The last two rows still carry a `status` because an automatic change leaves it in place. Had the team dropped the `actor.type` line, those rows would have entered the queues, and a reviewer would have been asked to examine an acceptance that no one made.

Staying out of both queues does not make a `lapsed` activity unimportant. It means that the attestation ended automatically because the control's check result or its current value no longer equals the one the attestation was saved on. It does not mean that the end date, `review_date`, went by. A separate sample rule matching `action == "lapsed"` on the same activity type handles those.